**Q: I like marking passages in Reader and jotting my thoughts next to them. Am I right that the Readwise plugin gives Claude tools for both the highlighting and the notes?**

A: You are right. The Readwise plugin for Claude works with highlights in Reader documents through three tools:

```
reader_get_document_highlights
reader_create_highlight
reader_set_highlight_notes
```

`reader_get_document_highlights` fetches a document's highlights, `reader_create_highlight` makes a new highlight, and `reader_set_highlight_notes` sets the notes on a highlight. These three belong to the plugin's Reader tools, which share the `reader_` prefix. They are listed separately from the plugin's `readwise_` highlight tools, a group that includes the similarly named `readwise_create_highlights`.